A board-game companion app answers rules questions, and every Claude API call carries the full rulebook, the errata and a line with the current time at the very top. Players find each answer slow to start.

The model is reading the same long prompt again on every call, so prompt caching is the first lever. Static content goes first: the rulebook and errata. Anything dynamic placed above the cache breakpoint reads cold, so the time line moves below it, next to the player's question. After caching, the developer trims or defers input the task doesn't use, such as rules for expansions the group doesn't own.

For a game whose rules fit in a short prompt, the gain in seconds can be too small to see, even where the cost saving is large. The change counts as a win only once timing shows a shorter wait and the project's eval shows quality held.